The wildcard entry `owner/*`, written for example as `acme-labs/*`, puts into a Claude Tag Bundle every repository that Claude's GitHub App reaches in that GitHub organization, including those it reaches later. Swapping the wildcard for named repositories has two effects. The list stops covering repositories that the App reaches in the future, and the swap counts as adding the named repositories, which organizations with restricted changes can't do. These rules apply in the Claude Tag API, a beta for Claude Enterprise organizations only.